**Q: One of my MCP servers keeps popping up a dialog in Claude Code asking me for input halfway through a task. Can I have a script answer it instead?**

Yes, with an `Elicitation` hook. An elicitation is a request from an MCP server for user input in the middle of a task, and Claude Code's default response is to open an interactive dialog for you. The `Elicitation` hook event fires on that request, so your script can intercept it and reply programmatically, and the dialog never appears. To limit the hook to the server that's asking, use the matcher, which for this event is compared against the MCP server's name. A hook that exits 0 without printing anything leaves the request to the dialog as usual.